Hana leads a small team writing firmware tools, and she wants her coding assistant to know the team's naming style, release workflow and module layout without anyone explaining them again.

In Claude Code, the fit is a CLAUDE.md file. It is a markdown file, written in plain text by a person rather than by Claude, that holds instructions and rules. Typical contents are coding standards, workflows and project architecture. Claude reads CLAUDE.md files at the start of every session, and they can be scoped to a project, to one user, or to a whole organization.

Hana's goal is to guide Claude's behavior deliberately, which is what CLAUDE.md is meant for. Because her rules concern one codebase and everyone working on it, she chooses project scope and writes the standards into `./CLAUDE.md`.